The plugin details view in Claude Code is what a user should check before installing a plugin. It shows three things: what the plugin will install, an estimate of its context cost, and a plain warning that Anthropic doesn't control what is inside third-party plugins. Running `/plugin install` with a plugin's name opens these details before the installation happens.